Tomás manages AWS for a small game studio and is testing model access for the team. He switches Claude models on and off in Amazon Bedrock several times in an afternoon, launching Claude Code after each change, and he doesn't want his laptop holding on to an earlier "no".

Claude Code has an environment variable for this. Its startup model checks test whether the account can use the models it plans to run, and a model the account can't invoke can be remembered as refused on that machine for up to a day. Setting `CLAUDE_CODE_SKIP_MODEL_ACCESS_MEMORY=1` stops Claude Code from remembering those refusals.

In Bash or Zsh, Tomás sets it before launching:

```bash
export CLAUDE_CODE_SKIP_MODEL_ACCESS_MEMORY=1
claude
```